Dmitri's team has a homegrown build dashboard. When a test fails, developers read the failure, switch apps, start a coding session with Claude, pick the repository, and type out the request by hand. Dmitri wants a button beside each failure that does the setup.

Claude Desktop offers a deep link intended for "Open in Claude Code" buttons in your own tools. The URL `claude://code/new` opens Claude Code inside Claude Desktop on macOS, Windows, or Linux, and its parameters prefill the composer, the box where the request is typed:

```
claude://code/new?q=Fix%20the%20failing%20test&folder=%2FUsers%2Fme%2Frepo
```

In this link, `q` carries the request and `folder` gives the absolute path of the working directory. Both are optional, and both values must be URL-encoded. Dmitri should tell his team to expect a confirmation dialog, since Claude Desktop treats any folder supplied through a link as untrusted and asks before using it.